d0 is Vercel's internal data science agent, maintained by the company's Chief of Software, Andrew Qu. After earlier phases built on sub agents and file systems, the version in service at the time of Qu's Q&A with Anthropic ran on roughly 100 skills covering aggregation, customer metrics, product metrics and time series data. Every scenario d0 handles is encoded as a skill. Qu's reasoning is that once something has been done accurately, it can be captured for the agent to recall later.